Getting a Python Claude Agent SDK project off the ground takes a package setup and a first script. The package setup is either a new `requirements.txt` or a run of `poetry init`, with further configuration files added only where they are needed. The first script is `main.py`: a basic query example that includes the proper imports and handles errors at a basic level. These are the Python steps laid out by `/new-sdk-app`, a slash command in Anthropic's agent-sdk-dev plugin.